# Worked example: grounding a tiered Social Studies lesson

Suppose a teacher in Texas uploads a Social Studies lesson and asks for below-level, at-level and above-level versions. Anthropic's `k12-lesson-differentiation` skill, which handles this kind of request in Claude for Teachers, sets out what Claude should gather first from the Learning Commons Knowledge Graph (KG), a connector holding state academic standards.

**Resolving the standard.** The lesson names a standard code, so the search uses it:

```
find_standard_statement(code=<code>, academicSubject="Social Studies", jurisdiction="Texas")
```

From the standard it selects, Claude is told to pull out the verbatim statement text, the `code` and the `caseIdentifierUUID`, and to hold on to that UUID for later calls. Any output that cites the standard must carry the statement text word for word, with no paraphrase.

**Finding what comes before and after.** The lesson also needs a prerequisite standard and a forward standard. The KG offers a tool named `find_standards_progression_from_standard`, but it has no data to return for social studies standards, and the skill says not to call it here. Claude is to work out both standards from knowledge of how the Texas standards align vertically, looking for instance at the grades on either side within the same strand.

**The same request with no connector.** Had the KG not been connected, no lookup would happen and no retrieved text or UUID would exist. The skill's instruction for that case is to proceed from best knowledge and put this footer on the teacher plan: "Generated without the Learning Commons KG. Standard text, prerequisite grounding, and misconceptions reflect general best practice."